**Gateway stopped honoring the base URL env var for our Bedrock upstream. Why?**

Claude Code 2.1.321 changed the Claude apps gateway so that its Bedrock, Vertex and Foundry upstreams ignore the `ANTHROPIC_*_BASE_URL` variables in the gateway's environment. A value set there no longer points any of those three upstreams somewhere else. To use another endpoint, set `base_url` on the upstream itself. For your setup, that means taking the address from the environment variable and putting it in `base_url` on the Bedrock upstream.